**Future timestamps in Claude for Manufacturing**

The shared guidance of Anthropic's Claude for Manufacturing plugin, `absent-is-not-zero.md`, says that "a timestamp from the future is not fresh, it is untrusted." A data source whose created, modified or transaction dates fall after the run time has a clock that is ahead or data seeded wrong. The guidance classes this as a critical freshness finding: the skill names that data source and its latest such timestamp, and states no age or "as of" for it. A due or promised date in the future is a commitment and does not count.